Users of a podcast research tool choose their model from a dropdown. One mode searches many transcripts through a custom tool and should return only matching quotes, without every transcript flooding the context. The backend uses the Claude API.

That mode calls for programmatic tool calling: Claude writes code that calls the search tool inside a code execution container and filters the results there. It requires the code execution tool at `code_execution_20260120` or later. On the Claude API's Messages API, the dropdown can offer these models:

- Claude Fable 5.2, 5.1 and 5
- Claude Mythos 5.2, 5.1, 5 and Claude Mythos Preview
- Claude Opus 5.6, 5.5, 5, 4.8, 4.7, 4.6 and 4.5
- Claude Sonnet 5.6, 5.5, 5 and 4.6
- Claude Haiku 5.5

Claude Haiku 4.5 stays out, since it accepts that tool version but does not support the feature.